An insurance brokerage built a claims-research agent on the Claude API, and its transcript keeps growing. A teammate pasted `compact_20260112` into the config hoping old lookups would simply disappear. That identifier belongs to a different feature.

Claude Platform has two features for long transcripts. Context editing prunes: the cleared content is removed, and nothing takes its place. Compaction summarizes. If the old lookups should be gone entirely, context editing is the match. It is in beta under `context-management-2025-06-27`, and its strategy types are `clear_tool_uses_20250919` and `clear_thinking_20251015`. If the agent needs a condensed record of earlier work, the team wants compaction, whose type is `compact_20260112` and whose beta is `compact-2026-01-12`. Neither compaction identifier is part of context editing. Teams that clear tool results on Claude Opus 5.6 or Claude Sonnet 5.6 should know these models get no warning first.